**Finding where and how a past session ran (Python Agent SDK)**

To see what a user first asked in a session, where it ran, and how it was labeled, read the metadata from `list_sessions()` in the Python Agent SDK. The earliest meaningful user prompt is in `first_prompt`, and the working directory is in `cwd`. The recorded Git branch is the one at the end of the session, stored as `git_branch`. A tag applied with `tag_session()` comes back as `tag`. Each belongs to `SDKSessionInfo`, and each may be `None`.

```python
from claude_agent_sdk import list_sessions

for session in list_sessions(directory="/path/to/project"):
    if session.tag == "needs-review":
        print(session.git_branch, session.first_prompt)
```